Evidence management is one of the four compliance tracking components defined by the compliance-tracking skill of Anthropic's Operations plugin (GitHub repository anthropics/knowledge-work-plugins). It records three things: what evidence is needed for each control, where that evidence is stored, and when the evidence was last collected. Timelines for collecting evidence belong to a different component, the audit calendar.